The IT director of a manufacturing company has heard that software can now read staff course progress from Claude Academy. Before she assigns anyone to the work, she wants to know whether the feature is fully released and which kind of account it requires.

Anthropic's Claude changelog lists access to Claude Academy enrollments through the Admin API as generally available on Enterprise plans, for eligible Claude Enterprise organizations. The entry is filed under the department "IT and admins" and the account type "Enterprise," so her team is the intended audience. If her company is an eligible Enterprise organization, its primary owner creates an Admin API key with the `read:academy` permission, and the company's software then reads the records from `GET /v1/organizations/academy/enrollments`.